**I just took over our Claude Desktop rollout and someone asked me about plugin marketplaces. Which settings should I be looking at?**

Start with the Plugins category of managed-configuration keys in Claude Desktop on 3P, the third-party deployment of the app. The category is small and holds two keys. The one that matches the question you were asked is `allowedPluginMarketplaces`, which the app labels "Plugin marketplaces". The second is `orgPluginSettings`, labelled "Organization plugin settings". Both keys also work with the Admin Console.

Some keys with "plugin" in the name are filed elsewhere. `allowedPluginMcpServers` and `deniedPluginMcpServers`, for instance, belong to the Connectors category rather than Plugins.